`anthropic.ContentBlockDeltaEvent` and `anthropic.TextDelta` are the two types that Go code matches to print Claude's text as it streams through the Anthropic Go SDK. An outer type switch on `event.AsAny()` selects `ContentBlockDeltaEvent`. An inner type switch on `eventVariant.Delta.AsAny()` selects `TextDelta`, whose `Text` field holds the piece of text to print.

```go
stream := client.Messages.NewStreaming(ctx, params)
defer stream.Close()
for stream.Next() {
    event := stream.Current()
    switch eventVariant := event.AsAny().(type) {
    case anthropic.ContentBlockDeltaEvent:
        switch deltaVariant := eventVariant.Delta.AsAny().(type) {
        case anthropic.TextDelta:
            fmt.Print(deltaVariant.Text)
        }
    }
}
```